To direct a Managed Agents session update at a given AWS region, put the region into the hostname rather than the path. With `$AWS_REGION` holding the region and `$SESSION_ID` holding the session to modify, the request target on Claude Platform on AWS is:

```bash
curl https://aws-external-anthropic.$AWS_REGION.api.aws/v1/sessions/$SESSION_ID
```

Signing options, headers and a JSON body complete the call. This address is the AWS form of the beta Update Session operation, `POST /v1/sessions/{session_id}`.